**Our support bot feels dumb. Can Claude give us one that's aware of context?**

*It's a canned FAQ widget, customers hate it, and I've been asked to replace it. No idea what to search for.*

The term you want is "customer support agent," which is the name of one of Anthropic's use-case guides. That guide shows how to build intelligent, context-aware chatbots with Claude to enhance customer support interactions, and it is written as an in-depth production guide.

If your team also needs incoming tickets classified and routed at scale, that is a different job with its own guide, called ticket routing. For the chatbot that talks with customers, follow the customer support agent guide.